`always_ask`, a permission policy that can be set on a tool in Claude Managed Agents, is the subject of a warning in Anthropic's openshell-policy README. On a tool that runs in the sandbox, such a policy should not be counted as a control independent of the agent. The reason is that one of the base policy's four session-pinned routes posts events to the agent's own session, and the public docs do not say which event types a session token may post.